A newly created session in the Claude Managed Agents beta that does no work may simply not have received an event yet, since creation alone only registers it. There are two ways to hand the agent a task. One is to send a user event to the session after it exists. The other puts the first event in the create request itself, using the `initial_events` field (`initialEvents` in Java and PHP, `InitialEvents` in C# and Go).